A legal operations manager is wondering how an offer review will know where her company has employees, or where the standard letter is kept, without her retyping it each time.

In Anthropic's claude-for-legal repository, the employment-legal plugin's hiring-review skill tells Claude to start by loading one configuration file:

```
~/.claude/plugins/config/claude-for-legal/employment-legal/CLAUDE.md
```

From it Claude is to take four things: the jurisdictional footprint (the states and countries where the company has employees), the hiring review triggers, the restrictive covenant policy and the location of the offer letter template.

The same file shapes the top of the review. The skill tells Claude to prepend the work-product header found in the file's `## Outputs` section. That header differs by user role, and the skill points to the `## Who's using this` section for the role.